**Why idle external tools cost little context in Claude Code**

Connecting Claude Code to an external service, such as a database, does not place every tool's full JSON schema into context up front. At the start of the session, Claude gets the tool names and the server instructions from each connected MCP server, and a schema follows once Claude needs that particular tool. Unused MCP tools take up minimal context because tool search is enabled by default.